**Rules for the `agents` roster of a `coordinator` (Claude Managed Agents)**

The `agents` roster lists the agents that a `coordinator` configuration may spawn as session threads, and the beta Create Agent endpoint of Claude Managed Agents (`POST /v1/agents`, header value `managed-agents-2026-04-01`) places conditions on it. Entries must point to distinct agents once `self` and string forms are resolved, and `{"type":"self"}` can appear once at most. Every referenced agent must exist and must not be archived. A referenced agent also must not have `multiagent` set, which is the depth limit of 1. Anthropic recommends `multiagent_20261001` over `coordinator`.